An IT support technician gets a ticket: a colleague's sandboxed agent on Windows refuses to start, reporting `profile_grant_outdated`. He wants to know what went wrong and how to clear it.

The error comes from `initialize()` in Anthropic Sandbox Runtime (Windows support is alpha). It appears only when a profile read grant, the on-disk read access to per-user tool folders, is recorded but cannot be trusted. The causes are a run that did not finish, a grant made by a release with a different list of readable and excluded paths, a grant made for another profile directory, or a record that is unreadable or lacks its exclusions. A mismatched list matters because a path excluded since would otherwise stay readable.

The colleague has two ways out: run `grantWindowsProfileRead()` (or `windows-install`) again to renew the grant, or call `forgetWindowsProfileRead()` to carry on without it.